**Redact a Memory Version on Google Cloud (Anthropic managed)**

On Google Cloud (Anthropic managed), the beta Redact a Memory Version endpoint is served from `claude.googleapis.com`. It redacts one entry in a memory's history. The URL contains the project, the `global` location and the workspace ID, followed by `/invoke` and the `/v1/memory_stores/...` path. Authorization uses a bearer token printed by gcloud, and the POST sets `Content-Length: 0`.

```bash
curl https://claude.googleapis.com/v1/projects/$ANTHROPIC_GOOGLE_CLOUD_PROJECT/locations/global/workspaces/$ANTHROPIC_GOOGLE_CLOUD_WORKSPACE_ID/invoke/v1/memory_stores/$MEMORY_STORE_ID/memory_versions/$MEMORY_VERSION_ID/redact \
    -X POST \
    -H 'Content-Length: 0' \
    -H 'anthropic-version: 2026-10-21' \
    -H 'anthropic-beta: agent-memory-2026-07-22' \
    -H "Authorization: Bearer $(gcloud auth application-default print-access-token)"
```